A film producer hosts planning calls in her studio's custom Windows app. A crew member has asked for automatic recaps to be switched on, and she wants the app to identify who asked and let her agree.

When another user asks to enable Zoom's Smart Summary, the host or cohost receives `onSmartSummaryEnableRequestReceived` in the Zoom Meeting SDK for Windows. The callback carries an `IMeetingApproveEnableSmartSummaryHandler*`. Its `GetSenderUserID()` method gives the requester's ID as an `unsigned int`, and `ContinueApprove()` approves the request. The studio's developer can follow the example in the Zoom plugin from Anthropic's knowledge-work-plugins repository:

```cpp
void onSmartSummaryEnableRequestReceived(
    IMeetingApproveEnableSmartSummaryHandler* handler) override 
{
    if (handler) {
        unsigned int requesterId = handler->GetSenderUserID();
        handler->ContinueApprove();
    }
}
```

The method name matters here. Enable requests use `ContinueApprove()`, whereas requests to start a summary come through a different callback whose handler uses `Approve()`.